**`user_message_uuids` on a result message (TypeScript Agent SDK)**

`user_message_uuids` is a field on the result message, the message that ends each of Claude's responses in the TypeScript Claude Agent SDK. It lets an application match a result to the user messages that the response answers. To use it in a streaming-input session, where an async generator yields `SDKUserMessage` objects to `query()`, set a `uuid` on each message you send. Then read `user_message_uuids` when the result arrives in the `for await` loop.